`container.skills` is where a Messages API request names the Agent Skills that Claude can use. Agent Skills are packages of instructions and optional resources that extend Claude. Every Skill listed there is identified by two values, its `type` and its `skill_id`. The request must also include the code execution tool, since that tool's container is the place where the Skills run.